A large PDF or screenshot may show up as a download link in the full eval hill-climbing report while smaller artifacts are embedded. This is intended behavior in the claude-api skill's workflow for improving Claude apps against an eval: embedding every file would make the report balloon. The cutoff is roughly 2 MB. An attached artifact below that size is embedded, and one above it is left on disk and linked for download. The file that receives the embedded content is `report.html`.